A hobbyist runs a public recipe-planning tool server with no login. He numbers each shopping list with a counter, then realizes that anyone could add one to their own number and read a stranger's list.

SEP-2567 (created 2026-03-11, status Final) covers this for the Model Context Protocol (MCP). On a server without authentication, a state handle (the ID a tool returns for later calls) is necessarily a bearer token, because possession is the only thing the server can check. The handle should come from a cryptographically secure random source with at least 128 bits of entropy, for example a UUIDv4 or 22+ characters of URL-safe base64. It should never be derived from predictable inputs, and it should have a bounded lifetime. He replaces the counter and adds an expiry. One tradeoff remains, as with "anyone with the link" URLs: whoever obtains the token has access for its lifetime.